A mobile product manager asks how often people get through using the app without it crashing. Her developer can answer from Sentry's release health data, which covers the crash-free rate. The Sentry API reference in the sentry-api skill of Anthropic's claude-tag-plugins repository places it at the organization's sessions endpoint:

```
GET /api/0/organizations/{org}/sessions/?field=crash_free_rate(session)&statsPeriod=14d
```

The `field` parameter chooses the measure; examples given are `sum(session)` and `crash_free_rate(session)`. The endpoint also accepts `groupBy`, `interval` and `statsPeriod`, the relative time window. As with every request in this API, `{org}` is the organization slug, and the call carries the header `Authorization: Bearer ${SENTRY_TOKEN}`.